Step 10 of the `onboarding` skill is where a plant using the Claude for Manufacturing plugin sets its commercial rates, such as the labor rate, burden rate and margin rules. The skill asks for each rate in plain language. Before it asks anything, it states where the numbers will be kept: on the plant's private rates page in their Claude account, and never on the setup page, which a teammate may be shown. That statement comes first so the person answering knows where the figures go.